Marisol is building an agent on the Claude API that helps a museum catalogue a large donated archive over many days. Her first version pastes every earlier finding into the opening prompt, and the prompt now crowds the context window before any new box is examined.

The Claude API memory tool, `memory_20250818`, fits this job. It is the key primitive for just-in-time context retrieval: the agent stores what it learns in files in a memory directory and pulls a file back only when it needs it. Notes on last week's letters can stay in storage while the agent works on photographs, so the active context holds what is relevant now. That matters most in long-running workflows like hers, where loading everything at once would overwhelm the window. The tool is client-side, so Marisol's application carries out the file operations.